A self-hosted Agent Proxy is a proxy that you run yourself, described in the Claude Code documentation, and it is one way to make Claude Tag domain entries take effect in an environment that you host. Domain entries are a Bundle's allow and block rules. In a self-hosted environment they apply only if the sessions send their requests through an Agent Proxy, and otherwise they allow and block nothing there. The Claude Tag API that manages these entries is in beta and available only to Claude Enterprise organizations.